**Porting advisor-handling code to Managed Agents**

Moving an application from the Claude API's beta advisor tool to Claude Managed Agents changes where the second model's advice shows up. With the tool, each consultation comes back in the response as an `advisor_tool_result` block. With an agent whose `multiagent` block has an enabled `advisor`, the advice is not sent in that form, so logic keyed to the block type needs rewriting. The advice reaches the application on the session's event stream, as thread events.